**Is the output of a GPLv3 program covered by the license?**

What a GPL-licensed program produces when run is covered only if its content makes it a covered work, meaning the unmodified Program or a work based on it. Running the unmodified Program is permitted without limit, fair use rights are acknowledged, and the granted rights last for the copyright term and cannot be revoked so long as the stated conditions are met. All of this comes from section 2, Basic Permissions, of the GNU General Public License v3.0, which Anthropic's anthropics/skills repository includes in its third-party notices as the license for FFmpeg 7.0.2.